**No built-in web tools, opt-in speed, async outside GovCloud**

Expect three things on this self-hosted Claude Managed Agents backend. Both web tools, `web_search` and `web_fetch`, are silently absent from agent runs. Fast mode needs an explicit opt-in, `fast_supported` set to `true` in a model's entry, and that opt-in is meant only for a model the provider actually serves in fast mode. Async tools are usable, although sessions created in AWS GovCloud must omit the `async_tools` field. The backend with this profile is the one selected by the `inference.provider` value `bedrock`.